A reviewer at a chess-coaching platform can open case files in the company's S3 bucket but gets denied when uploading her reply. Her lead also asks whether Anthropic could alter a reply once it's stored.

It can't. In a customer-owned bucket under Enterprise Frontier Safeguards (EFS, in beta), `review-responses/` is where your team writes its responses to Safety Cases, and no Anthropic role can write, change, or delete them.

Uploading takes two permissions beyond the ones for reading. Add them to the reviewer's own IAM policy:

- `s3:PutObject` on `review-responses/*`
- `kms:GenerateDataKey` on the bucket's key

Leave encryption at the bucket's default when uploading. Anthropic can't read a response that was written under another KMS key.